**Which Claude for Manufacturing handoff depends most on recording who approved it?**

The supplier-caused flag. It is one of the plugin's handoff contracts, the files that define what one skill emits and another consumes: `root-cause-capa` emits it and `supplier-quote-request` consumes it, in Chain 5. A general rule says that where a chain gates before a handoff, the payload carries who approved it and when, so that the consumer can tell an approved determination from a draft without guessing from context. According to the contracts README, this rule matters most for the supplier-caused flag, because the determination there is commercially significant.